**Need the built-in tool prompt sizes for the whole Claude Opus line, please.**

These are the tokens of the system prompt that the Claude API adds automatically when at least one tool is provided. The first number is for `tool_choice` `auto` or `none`, the second for `any` or `tool`:

- Opus 5.6: 285; no second count listed
- Opus 5.5: 286; no second count listed
- Opus 5: 286 and 406
- Opus 4.8: 290 and 410
- Opus 4.7: 675 and 804
- Opus 4.6: 497 and 589
- Opus 4.5: 496 and 588
- Opus 4.1 and Opus 4: 313 and 315

Opus 4.7's counts are the largest of any listed model. Opus 4.1 and Opus 4 are retired, except on Claude Models on Google Cloud (Google managed) and, for Opus 4.1, Bedrock.